Bringing a channel or workspace that stores a restricted runner pool under Terraform starts with learning the pool's ID, which begins with `ccpool_`. The Claude Tag channel and workspace data sources report it at `settings.environment_id`. Copy that ID into the resource's `environment_id` setting, since omitting it would attempt to clear the pool and the apply would fail. Only Claude Enterprise organizations have access to the beta Claude Tag API.